**On Google Cloud today with plain requests, agents next quarter**

*We call Claude on Google Cloud with the Messages API now, and the roadmap has Managed Agents coming. I want OpenTelemetry traces for both phases. Which offering fits?*

Claude Models on Google Cloud (Anthropic managed) fits both phases. For the first phase either offering works, since the Anthropic managed and the Google managed versions of Claude Models on Google Cloud both support OpenTelemetry, the vendor-neutral tracing standard, for the Messages API on all models. They differ in the second phase. Only the Anthropic managed offering also lists Managed Agents, with the status "Available" on all models. The Google managed offering has no Managed Agents entry, so confirm which of the two you are using before you plan on session traces.